Dropped reasoning isn't billed when a conversation leaves Claude Fable 5.2 for Claude Opus 5.5, yet the first turn on Claude Opus 5.5 should still be expected to cost more and take longer. The call goes through with its text and tool calls intact, and later turns proceed without what Claude Fable 5.2 reasoned. A move in the other direction loses no reasoning. The asymmetry comes from thinking blocks: Claude Fable 5.2 reads those of Claude Opus 5.5, and Claude Opus 5.5 can't read those of Claude Fable 5.2.